**Chatty question, sorry! My order schema has a `quantity` integer with `minimum: 100`. A friend says that with Claude structured outputs there are really "two schemas" in play. What does she mean?**

She means the schema you wrote and the simplified one Claude receives. Most Claude SDK helpers transform unsupported constraints before sending, and `minimum` is one of them. In the sent version, `quantity` is a plain integer, and its description now contains `{minimum: 100}`.

Your original version still matters if the helper validates responses. In that case, the response is compared with `minimum: 100` in your own code. That check exists only in helpers that validate. None of this rewriting applies to the Java SDK, whose local schema validation rejects unsupported constraints.